Unstructured study data, errors in scientific documentation and the difficulty of querying databases are three pain points in scientific research. To address them, the biotech R&D platform Benchling launched a trio of Claude-powered AI assistants, one per problem. In that order, as Anthropic's case study names them, they are Data Entry Assistant, Notebook Check and SQL Assistant.